Vulnerable participants, as described by the NIH/FDA protocol template in Anthropic's Clinical Trial Protocol skill, include but are not limited to pregnant women, those who lack consent capacity (including the mentally ill), prisoners, cognitively impaired participants, children and employee volunteers. Where appropriate, Section 5.5 of the protocol should justify including such participants and the strategy for recruiting them. It should also include safeguards for protecting vulnerable populations, and the template refers writers to OHRP guidelines when choosing the study population.